**`orderBy`, `downloadUrl` and `exportType` are the wrong names**

Someone polling a TRES Finance report might reach for `orderBy` to sort, `downloadUrl` to fetch the file and `exportType` to read the report's type. All three are wrong on the `report` query and, by the account of the TRES Finance plugin for Claude Code, fail silently. The working names are `ordering`, `link` (which holds a presigned S3 URL) and `exportFormat`. The plugin lists them as field and argument gotchas in its `tres-report-create` skill.